How much has the organization spent on Claude since midnight UTC? One endpoint can answer, and only partly. The legacy cost report in the Admin API works in whole days and cuts off at the most recent UTC midnight, which rules it out. The newer beta endpoint does include the current day, though its figures are complete only up to the point named in each response's `data_refreshed_at`. So send the question to `GET /v1/organizations/analytics/cost`, not `GET /v1/organizations/cost_report`, and read that field next to the total.